**A new create request as the fix for `thread_not_found`**

A create request, the request that starts a Claude Messages API message thread, accepts every async tool result that a request without `thread` accepts. This makes it the recovery path after a `thread_not_found` 404 error: replay the conversation from your own copy in a new create request, and include the result that failed. The fix isn't permanent. The replacement thread can expire as well, and on some threads every request with a later result returns the error again.